Under a minute is how long Anthropic's Python async tool loop tutorial program usually keeps trying a failing Claude Messages API request, unless the API specifies how long to wait, which stretches the time. After that, a background test run is stopped by the program's cleanup step, because the loop has ended. An error that the SDK doesn't retry has the same effect. The window comes from the client's 10 retries, configured as `max_retries=10`.